**Decision guide: the earliest Anthropic Java SDK release that has the capability you need**

A Java team that maintains an old dependency on the Anthropic Java SDK (`anthropic-sdk-java`) can use release dates to tell whether its pinned version includes a capability. Each row names the release that introduced it.

| You need | Introduced in | Date |
|---|---|---|
| The results endpoint | 0.1.0-alpha.9 | 2025-01-22 |
| Claude 3.7 and thinking | 0.4.0 | 2025-02-24 |
| Images or PDFs given by URL | 0.5.0 | 2025-02-27 |
| Amazon Bedrock or Vertex | 0.6.0 | 2025-03-05 |
| Turning tool calls off | 0.6.0 | 2025-03-05 |

If the application uses thinking with Claude 3.7, 0.3.0 is too old, because both the model and thinking support arrived together in 0.4.0.

If the images or PDFs that Claude should read live at web addresses, look for 0.5.0. It added URL source blocks, which identify an image or a PDF by its URL. As a smaller convenience, 0.5.0 allowed the params object to be left out of a call when none of its params are required.

If requests must go through Amazon Bedrock or Vertex, the floor is 0.6.0. That release also added support for disabling tool calls.

If an alpha build older than 0.1.0-alpha.9 mishandles message roundtripping, note that this alpha made roundtripping more robust in addition to supporting the results endpoint.

When several rows apply, the latest one decides. An application that needs both thinking and Bedrock needs 0.6.0 at minimum.